**Handing the resume loop to the client library**

Writing a loop that returns resumption tokens is optional, since an Anthropic SDK client can be created with a helper that continues paused turns up to a per-turn limit. A Go program uses `betaresumption.WithResumes()`, a Rust program `beta_max_resumes()`, a C# program `BetaAutoResumeHandler`, and a Java program `BetaAutoResumeInterceptor`. TypeScript has `betaAutoResumeMiddleware()`, and Python has `BetaAutoResumeMiddleware`:

```python
from anthropic import Anthropic, BetaAutoResumeMiddleware

client = Anthropic(middleware=[BetaAutoResumeMiddleware(max_resumes=3)])
```

All of them automate Resumable Messages, a beta feature of the Claude API.